Two line items on one Xero bill must never be flagged as duplicates of each other, because together they make up a single document. For QuickBooks, Anthropic's month-end-prep skill (Small Business plugin) has the rule "group by `TxnID` before comparing"; the Xero version is "compare documents, never lines." A split bill of this kind is recognisable by its `line_item_cardinality` being above 1.